**How to cap a Claude Managed Agents session at a dollar amount (Python)**

Claude Managed Agents (beta, header `managed-agents-2026-04-01`) lets you limit a session's spend with a budget. The limit is compared against list cost, the session's consumption priced at public list rates.

1. **Convert the limit to cents.** The `amount` field holds a whole number of US cents. For $5 write `"500"`, for $1.25 write `"125"`, and for 50 cents write `"50"`.

2. **Write it as a string.** The value must be greater than zero and have no leading zeros. A decimal such as `"25.00"` is rejected. The API takes a string so that float rounding never touches the amount.

3. **Set the currency to `USD`.** The field takes an uppercase ISO-4217 code, and no other currency is supported.

4. **Pass the optional `budget` field when you create the session.** Its `type` is always `"limit"`, and `max_list_cost` is the cap itself. With the Python SDK, and an existing `agent` and `environment`:

```python
session = client.beta.sessions.create(
    agent=agent.id,
    environment_id=environment.id,
    budget={
        "type": "limit",
        "max_list_cost": {"amount": "125", "currency": "USD"},
    },
)
print(session.id, session.budget.max_list_cost.amount)  # sesn_01... 125
```

This session is capped at $1.25.

5. **Expect the final figure to land at or slightly past the cap.** The platform checks list cost before each model request and never cuts one off midway. A request admitted while the session is under the cap finishes even if it carries the total over. A session with a `"50"` cap can therefore pause showing a `list_cost` of `"53"`, which is normal behavior.